For someone who wants to work with ministry data by talking to Claude in natural conversation, the Claude marketplace has an entry built for that purpose. It links Claude to Planning Center and is published under the name Planning Center. The short line shown beneath that name on the marketplace page is "Interact with your church data".